**We've been arguing in standup about which effort setting to use for our ticket-summarizing feature on the Claude API, and honestly everyone is guessing. Is there a sensible way to get numbers instead of opinions?**

Run a direct comparison. Take one prompt, such as a representative ticket from your feature, and send that same prompt to Claude at every effort level. For each run, record two measurements: the tokens used and the time taken. Because the prompt is held constant, you can line up the results and see how the effort levels compare on your own input. Anthropic publishes a thinking example named "Comparing effort levels" that follows this method, sending a single prompt at each level and comparing tokens and time.